Hassan is building a Go inspection tool that shows the separate strands of activity inside one assistant run. He passed the run's ID to every call, and he also went looking for a way to create a strand himself.

The relevant beta resource in the Anthropic Go SDK (anthropic-sdk-go) is `client.Beta.Bedrock.Sessions.Threads`. It has three methods and no `New`, `Update` or `Delete`. `List` calls GET /v1/sessions/{session_id}/threads and takes `sessionID`. `Get` calls GET /v1/sessions/{session_id}/threads/{thread_id}, and `Archive` calls POST /v1/sessions/{session_id}/threads/{thread_id}/archive. These two take `threadID` as their only positional ID.

```go
// Params types: anthropic.BetaBedrockSessionThreadListParams,
// anthropic.BetaBedrockSessionThreadGetParams,
// anthropic.BetaBedrockSessionThreadArchiveParams
threads, err := client.Beta.Bedrock.Sessions.Threads.List(ctx, sessionID, listParams)
thread, err := client.Beta.Bedrock.Sessions.Threads.Get(ctx, threadID, getParams)
thread, err = client.Beta.Bedrock.Sessions.Threads.Archive(ctx, threadID, archiveParams)
```

`Get` and `Archive` return `*anthropic.BetaManagedAgentsBedrockSessionThread`, and `List` returns a `*pagination.PageCursor` of that thread type.